**Q: We're on a Team plan, but we never put managed settings on anyone's laptop. My hunch is that a developer who signs in with a different account and relaunches Claude Code could end up without the sec-default protection. Am I right to think so?**

Your hunch is right. Claude Code seats sec-default, its built-in security default for organizations, for a Team or Enterprise organization. How a person signs in before a launch is theirs to decide, however, so a seat that rests on the plan alone follows the sign-in at the next launch. Within a running session the mod stays put: another sign-in seen at a reload does not unseat it. Across launches, managed settings on the machine are what hold sec-default in its seat.